Daniel maintains three repositories and has a Claude Code session going for each. When he looks at them in claude.ai/code, he has to open them one at a time to work out which belongs to which project.

Remote Control in Claude Code accepts a name for this purpose. Version 2.1.69 (March 5, 2026) added an optional name argument to both `/remote-control` and `claude remote-control`, and the name becomes a custom session title visible in claude.ai/code.

As a slash command, the name follows the command:

```
/remote-control My Project
```

From the shell, he passes it with `--name`:

```
claude remote-control --name "My Project"
```

Daniel replaces "My Project" with each repository's name so the three titles differ. Because the argument is optional, both commands still run without one.